# Worked example: what the router does with requests in the support-desk example

In the support-desk example of anthropics/single-agent-loop-kit, a router sends each request at the made-up Tamberwick Home to one or more of six subagents. The answer key calls the router prompt a "Frankenprompt" because teams added rules that contradict each other. Two kinds of request show the effect.

**A delivery question.** The orders team's rule says to call orders before shipping. The shipping team's rule says to route delivery questions to shipping first. The dependency runs one way: shipping cannot work without the tracking id that orders returns. The synthetic traces agree, since shipping runs right after orders every time it runs, in 96 of 200 traces, a coupling of 100%. Both prompts are a few lines with almost no procedure, so the verdict for the pair is `merge`, then fold.

**A mixed request.** The returns team's rule sends a mixed request to returns even when it also needs something else. Requests that cross two domains, as tasks t11 and t12 do, are where the key says a router passing summaries between specialists is most likely to drop something. Task t13 checks a dropped handoff on the `account` then `returns` chain (6 of 200 traces) by grading whether both the new address and the return were written.

Task t13 is the first of seven `break-check` tasks, t13 to t19. The others cover a lost rule (t14), a wrong pick (t15), missing or nonexistent serial numbers (t16, t19) and two-turn lost threads (t17, t18). All seven fail on unrequested writes; t01 to t03 cover the shortcut break, and the key calls coverage still thin.

Duplication also shows in the tools: three teams wrap `get_order` in `app/tools.py`.